Before removing an encryption key from your key management service (KMS), check whether your default workspace uses it, because Anthropic stores webhook endpoints there. No field shows which key protects a value, but an endpoint created, updated, or given a new signing secret after the key took effect depends on it. Deleting that customer-managed encryption key leaves Claude API organization webhooks (beta) with no way back: failed deliveries and failed get, delete, list, create, update, and replace-secret requests stay failed, and creating another endpoint is no longer possible.